**"Only report high-severity issues" and recall on Claude Sonnet 5**

"Only report high-severity issues" is one of several conservative code-review instructions, along with "be conservative" and "don't nitpick," that can reduce measured recall on Claude Sonnet 5. Recall is the share of real bugs that a review reports. Claude Sonnet 5 might comply with such wording more faithfully than earlier models did and withhold findings under the stated bar. In a harness tuned for an earlier model, the drop is likely a harness effect rather than a capability regression.